**`BetaBashCodeExecutionOutputBlock` and `BetaBashCodeExecutionOutputBlockParam`**

These two object types belong to the beta Messages API of the Claude platform, and the second is the parameter counterpart of the first. Both have the same pair of fields:

```
type: "bash_code_execution_output"
file_id: string
```

The `type` field always holds the literal `"bash_code_execution_output"`, and `file_id` is a string. On `BetaBashCodeExecutionOutputBlock`, `type` is listed with the default `bash_code_execution_output`.